**Mock interview: choosing a Claude model for contract summaries**

*Interviewer:* A client wants leases summarized through the Claude API. Which model do you propose?

*Candidate:* Claude Opus 5.6, because a legal summary has to be accurate. I would try something smaller, such as Claude Haiku 5.5, once the length or the number of documents turns cost into a concern.

*Interviewer:* Anthropic's sublease cost estimate has no Opus 5.6 column. What do you quote?

*Candidate:* The Claude Opus 5.5 figures, as a guide. The two models share the same rates, $4.00 USD for a million input tokens and $20.00 USD for a million output tokens. I would warn the client that token counts can differ between them, so the totals may not match.

*Interviewer:* And Haiku 5.5 costs $0.10 per million input tokens?

*Candidate:* Only while the prompt is 100,000 tokens or fewer. In that range input is $0.10 USD and output is $0.50 USD per million tokens. A longer prompt is billed at long-prompt prices, which are five times higher: $0.50 USD for input and $2.50 USD for output.

*Interviewer:* The client's leases run to 300,000 characters. Which rates apply?

*Candidate:* Anthropic's estimate puts an agreement of that size at roughly 108,000 input tokens, which is past the line, so the long-prompt prices apply.

*Interviewer:* What about a lease that looks borderline?

*Candidate:* I would run token counting on it with `claude-haiku-5-5` as the model. That shows which of the two Haiku 5.5 price levels the document falls under.